**Template-based generation (Claude Code plugins)**

Template-based generation is a Claude Code plugin command pattern in which the command loads a template bundled with the plugin and asks for output about its first argument, `$1`, that follows the template's structure. The template is referenced with `@` and `${CLAUDE_PLUGIN_ROOT}`, which resolves to the plugin directory. Anthropic's plugin-dev command-development reference recommends it for standardized output generation. Its example produces component documentation:

```markdown
---
description: Generate documentation from template
argument-hint: [component-name]
---

Template: @${CLAUDE_PLUGIN_ROOT}/templates/component-docs.md

Generate documentation for $1 component following the template structure.
Include:
- Component purpose and usage
- API reference
- Examples
- Testing guidelines
```